**What can end a very large self-hosted Managed Agents session for good**

A session on a self-hosted Claude Managed Agents server can grow until it hits a size limit, and in that case it ends permanently. Two limits have this effect: one on the events of a thread read into memory, and one on the messages sent in a single model call. The floor for a custom value is 1 MiB for both, so nothing smaller should replace a default. The settings involved are `limits.max_event_read_bytes` and `limits.max_model_request_bytes`.